**Keeping startup fallback inside an organization's allowlist**

When an unpinned default model is unavailable at startup, Claude Code on Google Cloud's Agent Platform (formerly Vertex AI) falls back to an earlier or lower-tier model. An organization that wants those checks and that fallback confined to approved models lists them in `availableModels`, using the IDs sent to Agent Platform because matching is done against those, and turns on `enforceAvailableModels` in managed settings. Claude Code must be v2.1.287 or newer. For Opus 4.8 plus Sonnet 4.6:

```json
{
  "availableModels": ["claude-opus-4-8", "claude-sonnet-4-6"],
  "enforceAvailableModels": true
}
```